**Is it safe for my retry logic to call cancel twice on a Claude Managed Agents dream? What if the dream finished in the meantime?**

Twice is safe; after it finished is not. A dream is the asynchronous research preview job that rebuilds a memory store. In the Python SDK you stop one with:

```python
client.beta.dreams.cancel(dream.id)
```

The outcome depends on the dream's status when the call arrives:

- `pending` or `running`: the dream moves to `canceled` immediately.
- `canceled`: the call is an idempotent no-op, so a retried cancel does no harm.
- `completed` or `failed`: the call returns 400.

Because a running dream can complete or fail before your cancel lands, have your code handle that 400 and retrieve the dream to see how it ended.